**Q: Any gotchas specific to `bedrock-runtime`? We're pointing a working Claude service at it next sprint.**

Two features that are GA on all five platforms serving Claude behave differently on Amazon Bedrock's `bedrock-runtime` endpoint.

The first is automatic prompt caching, which you turn on by putting `cache_control` at the top level of the request. This endpoint answers such a request with a 400. Prompt caching itself still works, so mark explicit cache breakpoints instead.

The second is the server-side tool search tool. It works when you call Claude through Bedrock's InvokeModel API and does not work through the Converse API. Audit your service for both before the cutover. Bedrock serves Claude Opus 5.6, Claude Sonnet 5.6, Claude Fable 5.2 and Claude Mythos 5.2 only on this endpoint.